An account manager at a small advertising agency looks after search campaigns for a bakery chain, a law office and a gym. A tool that handles only one business would be of little use to him, so he checks that point first.

The Claude marketplace listing for Adspirer Search Ads addresses it directly: "Manages multiple brands and client accounts — built for in-house teams and PPC agencies." PPC stands for pay-per-click, the kind of search advertising his agency sells. Two audiences are named. One is agencies like his, which work across client accounts. The other is in-house marketing teams, which may have several brands of their own. In both cases the plugin works as a paid search agent across Google Ads and Microsoft Advertising (Bing Ads), planning, launching and running campaigns while the user approves the moves.